**Q: First week using Claude Code here. When I ask it for a plan, what should I ask for, and how do I know the plan is good enough to stop revising?**

The plan mode play in Anthropic's AI-native SDLC playbook (August 21, 2026) lays out the steps. Start the session in plan mode, where Claude reads the code without changing it. Give Claude intent.md (the original idea) and spec.md (the approved spec), and ask for an implementation plan naming the files that change, the order of the work, and the tests that prove it.

Next, interrogate the plan. Ask what the change could break, which step is riskiest, and what other options Claude chose not to take. The stopping test is to iterate until an engineer who never saw the conversation could implement the change from the plan alone.